**Getting "plugin eval is currently unavailable". Which setting or environment variable on my laptop do I flip to re-enable it?**

There isn't one. When `claude plugin eval` prints that message, Anthropic has switched the command off server-side, and nothing on your machine turns it back on. Changing your local Claude Code configuration or editing your plugin's eval suite won't help.

What you can do is update Claude Code and retry later:

```bash
claude update
```

Then open a fresh session at a later time and run the command again. Check the wording carefully too. "plugin eval is currently in early access" is a separate message, which means your build predates the command's general availability.